**Publishing plugins from a plain web server**

Noor runs IT for a manufacturer that has no Git hosting. She plans to put the plugin list on one internal web server and the zip files on a separate file server.

Claude Desktop on 3P, the third-party deployment, supports web hosting through an `allowedPluginMarketplaces` entry (since 1.17377.1) with `source` set to `url`, pointing directly at a `marketplace.json` over HTTPS.

```json
{ "source": "url", "url": "https://plugins.example.com/marketplace.json" }
```

That `marketplace.json` lists each plugin as an `archive`, which is a zip `url` plus its `sha256`. Her two-server plan needs one change, because archives must be on the same origin as the manifest. The zip files therefore belong on `https://plugins.example.com` as well. She has to open that host on the firewall, and any credential is sent only to it.